**A teammate tweaked the custom properties on our light Claude button. What should I restore them to?**

The `.claude-button` class defines four CSS variables, and their values produce the light version of the Claude sign-in and Linked billing buttons in the Claude Platform OAuth beta:

```css
.claude-button {
  --claude-button-fill: #FFFFFF;
  --claude-button-fill-hover: #F5F4ED;
  --claude-button-text: #141413;
  --claude-button-border: #87867F;
}
```

The fill is the background, the hover fill is the background under the pointer, and the other two color the words and the border. This excerpt shows only the variables, so keep the class's remaining declarations in place. Reverting is the right call: the colors are fixed, and the only parts of the look you may change are the size and the choice of light or dark.